**Q: I've got several indices in my LlamaIndex app, and each user question needs to reach the appropriate one. Does Anthropic have an example of that?**

Yes, the Claude Cookbooks include one. In the `third_party/LlamaIndex` folder of anthropics/claude-cookbooks, the notebook `Router_Query_Engine.ipynb` shows how to use `RouterQueryEngine`, the LlamaIndex component that routes user queries to different indices. LlamaIndex is a data framework for LLM-based applications that benefit from context augmentation, and this notebook is one of six cookbooks in that folder for building LLM applications using Anthropic and LlamaIndex. It appears second in the folder's README, after `Basic_RAG_With_LlamaIndex.ipynb`.